**What trusted entries in `autoMode.environment` permit**

The `autoMode.environment` setting in Claude Code holds the domains, buckets, and services you trust. In auto mode, where a classifier model reviews Claude's actions instead of you, sending data to those listed destinations is allowed by default. The allowance is limited to data flow. Destructive operations and credential operations on the same infrastructure fall outside it, so listing a bucket as trusted lets Claude send data there but does not by itself approve deleting the bucket's contents.